**Q: Twenty turns into a support chat, my app needs to give Claude a new instruction, sometimes scoped to a single turn. What's the feature called?**

Mid-conversation system messages. They let you append a system message partway through a Claude API conversation, on the models that accept one, so first confirm that your model does. For the narrower case, look at turn-scoped system messages, which have their own beta header. If your app uses prompt caching, read how an appended system message affects the cache before rolling this out. The way to append the message, the accepting models, the turn-scoped beta header and the cache effect are all at `https://platform.claude.com/docs/en/build-with-claude/mid-conversation-system-messages.md`.